**`"Bash"` set to `"ask"` in `builtinToolPolicy`**

`builtinToolPolicy` with `"Bash"` set to `"ask"` makes Claude ask before each command it runs in the advanced file analysis sandbox, the isolated VM that executes code on attachments in Chat in Claude Desktop on third-party (3P). Without this setting, sandbox commands run with no approval prompt. The policy isn't limited to Chat: it applies to tasks and Code sessions as well, so an admin who sets it changes command approval on those surfaces too.